A clinical research associate plans to save time by taking candidates' earlier blood work and history from their regular care instead of repeating the tests. He asks how the protocol should describe this.

Section 8.1, Efficacy Assessments, of the FDA clinical protocol template in Anthropic's clinical-trial-protocol skill (anthropics/healthcare GitHub repository) covers the case. If an individual's medical chart, or results of diagnostic tests done as part of regular medical care, will be used for screening or as part of collecting trial data, certain rules should be followed as applicable: Health Insurance Portability and Accountability Act (HIPAA) rules, other relevant federal or state laws, and local institutional requirements.

In that case Section 8.1 should also note which information is to be obtained through review of existing data. The associate lists the blood results and history items there. The skill's README states that generated protocols do not substitute for legal review.